**Archiving a Bedrock agent from the shell**

From a terminal, archiving a Claude Managed Agents agent on Amazon Bedrock takes five shell variables and no JSON payload. They are `AWS_REGION`, `AGENT_ID`, `AWS_ACCESS_KEY_ID`, `AWS_SECRET_ACCESS_KEY` and `AWS_SESSION_TOKEN`. Once they are set, this bodiless POST does the job:

```bash
curl https://bedrock.$AWS_REGION.amazonaws.com/anthropic/v1/agents/$AGENT_ID/archive \
    -X POST \
    -H 'anthropic-version: 2026-10-21' \
    -H 'anthropic-beta: managed-agents-2026-04-01' \
    --aws-sigv4 "aws:amz:$AWS_REGION:bedrock" \
    --user "$AWS_ACCESS_KEY_ID:$AWS_SECRET_ACCESS_KEY" \
    -H "x-amz-security-token: $AWS_SESSION_TOKEN"
```

The operation that this command invokes is the beta Archive Agent endpoint of the Claude API.